# Errata for an internal wiki article on clearing attestations

These corrections apply to an illustrative team wiki article about the Security posture page in claude.ai, where members save attestations, with optional comments, on controls.

**1. Wiki: "Clearing needs a separate permission."**
Correction: any member who can attest can also clear. The page asks for confirmation, and the clear then deletes the comment irreversibly.

**2. Wiki: "The command is always in a menu."**
Correction: in the control's details, **Clear attestation** sits in the actions menu at the end of the attestation's line, but some attestations show a trash-icon button instead. An ended attestation on an automatic or information-only control is one example.

**3. Wiki: "The confirmation always warns about comments."**
Correction: when your organization cannot see the comment, the confirmation normally says nothing about it. Clearing does end that refusal, at the price of permanently deleting the hidden comment and ending an attestation still in effect.

**4. Wiki: "The confirmation text is fixed."**
Correction: after a loading failure it normally gains the sentence "Clearing also deletes any comment that couldn't be loaded." On an accepted risk for an automatic or information-only control, "reason" replaces "comment." The refusal messages make the same swap there and use "accepted risk" for "attestation."

**5. Wiki: "The refusal message always determines the confirmation."**
Correction: there is one exception. It covers an Accepted risk or Failed attestation on an automatic control, noted as not in effect because the control's check passes. Whichever message appeared, the confirmation says any saved comment ("reason" for an accepted risk) will be deleted and clearing cannot be undone. The "couldn't be loaded" sentence is left out.